Users waiting on a Claude API agent benefit from a line of status, and the right feature depends on the moment. Between one tool call and the next, with the reasoning kept hidden, an app can show Claude's brief notes on its findings and its next step; these are progress updates. While Claude is still reasoning through the problem, an app can show a short status line instead, which is the job of thinking titles.